# Choosing an MCP Inspector client by task

`mcp-inspector` launches one of three clients, selected with `--web`, `--cli` or `--tui`, and it picks the web client when no mode flag is given. Each client defines its own flags, so the task often settles the choice.

**Do you want to load test an MCP server?** Use the CLI, the only client that can. Passing `--load` selects a load test, and the `--load-*` flags shape the run and judge it. Examples include `--load-concurrency`, `--load-duration`, `--load-rate`, `--load-scenario` and `--load-max-p99`.

**Do you want to call a server from a script?** That is also the CLI's job. The entire scripting surface belongs to it, including `--method`.

**Are you changing the Inspector's own code?** Start the web client with `--dev`, which swaps the pre-built bundle for the Vite dev server:

```bash
mcp-inspector --web --dev
```

The flag is web-only and is meant for work on the Inspector itself.

**Do you need to supply OAuth client settings?** All three clients accept them, by two different routes.

| Client | How OAuth client settings are supplied |
| - | - |
| CLI | `--client-config`, `--client-id`, `--client-secret`, `--client-metadata-url`, `--callback-url` |
| TUI | The same five flags |
| Web | The Client Settings dialog |

If the settings must arrive as command-line flags, choose the CLI or TUI, since the web client does not define those five. Someone who prefers a dialog can stay in the web client and set the same values there.

Whichever client you choose, put the mode flag first and pass only one. Passing two fails with `Specify at most one of --web, --cli, or --tui.`